While prototyping a bedtime-story app in early February 2025, a developer tuned a prompt in the Claude Console and then called the API from code without setting a temperature. The two environments were not running with the same setting: new Console prompts started at temperature 0, while the API's default differed.

Anthropic removed that mismatch on February 24, 2025. The default temperature in the Console for new prompts changed from 0 to 1, for consistency with the default temperature in the API. A story prompt created in the Console from that date began at 1.

The change had a limit. Existing saved prompts were unchanged, so the developer's early-February prompt kept the temperature it had been saved with. To preview stories at the new default, he could either create a new prompt or set the saved prompt's temperature to 1.